The option labelled "Commit the eval and transcripts" in `/claude-api build-eval` extends the recommended commit by one directory. It includes the runner, the inputs, the grader and `.claude/hillclimb/<flow>/`, and it adds `traces/`, where the transcripts of the eval's runs are kept. The workflow quotes the resulting file count and size in the form "M files, ~Y MB". This choice is worth making only when the transcripts themselves are evidence that the user wants in the repo.